**How to send Claude a reminder that lasts one turn**

A turn-scoped system message is a `role: "system"` message that the Claude API clears automatically. It is a beta feature, and it suits a nudge that Claude should read once during a tool loop.

1. Add the beta header `mid-conversation-system-clear-at-2026-08-21` to the request.
2. Append the user message that holds the `tool_result` blocks for the current round.
3. Append the reminder behind that user message, with `clear_at` set to `"next_user_message"`:

```json
{
  "role": "system",
  "clear_at": "next_user_message",
  "content": "Run the linter before you report that a task is done."
}
```

4. Continue the loop. As soon as another user message follows, the API clears the reminder and Claude no longer reads it. A user message made up entirely of `tool_result` blocks triggers the clearing too.
5. Keep sending the reminder in `messages` on every later request, including after it has cleared. On models with preserved thinking, the thinking that came after a reminder becomes invalid if the reminder is deleted or reworded. The exception is a reminder containing something that has to be removed.

Two fallbacks cover setups where these steps are unavailable. An application that does not send the beta header uses an ordinary system message and leaves it where it is. That message never clears, so repeated reminders accumulate over the conversation. A model that accepts no system messages gets the reminder as a text block inside the user message. On the platforms that accept mid-conversation system messages, every model with preserved thinking accepts them.